For refused requests, `/claude-api migrate` (the `claude-api` Agent Skill's model migration subcommand) does up to three things. It inserts a check for `stop_reason: "refusal"` ahead of any read of response content. It updates fallback code written against earlier preview shapes. It also adds retry code using server-side fallback (typically `fallbacks: "default"`), the SDK middleware, or a fallback credit when the target is Claude Fable 5.2, Claude Fable 5.1, Claude Fable 5, Claude Opus 5.6, Claude Opus 5.5, Claude Opus 5, Claude Sonnet 5.6 or Claude Sonnet 5.5.